**Q: I've never written a JSON schema. What pieces does one need for getting JSON back from the Claude API?**

For structured outputs, the Claude API feature that takes a JSON schema in the request's `output_config` parameter, start with `"type": "object"` and add three main parts. Here is a repair ticket schema in Python:

```python
TICKET_SCHEMA = {
    "type": "object",
    "properties": {
        "unit": {"type": "string"},
        "urgent": {"type": "boolean"},
        "summary": {"type": "string"},
    },
    "required": ["unit", "urgent", "summary"],
    "additionalProperties": False,
}
```

`properties` names each field and its type; `urgent` is a Boolean, so its value is always true or false. `required` lists the fields that every reply must include. `additionalProperties` is set to false so that Claude doesn't add other fields, and the API requires that setting. Keep the schema to the fields your app needs, since extras make replies slower and more expensive.